A staffing agency's automation creates cost codes in a weekly batch, so recruiters often spend days in a new claude.ai project before it gets its label. Those first days keep appearing with a `null` code.

The label is a project tag, a key such as `cost_code` with a value such as `CC-4410`. Usage and Cost Analytics API reports by project tag credit usage to whichever value the project held at the moment the usage happened. Setting the tag afterward leaves earlier usage where it was, and changing or removing one doesn't move it either.

The remedy is ordering: tag the project before anyone starts working in it. Tags can be set in claude.ai or through the Admin API, so the step can move into project setup. These reports are in beta, for Claude Enterprise organizations with access to project tags.